**`autoModeEnabled` and `disableBypassPermissionsMode` for site approvals**

`autoModeEnabled` set to `false`, together with `disableBypassPermissionsMode` set to `true`, keeps the approval question for every site in the built-in browser of Claude Desktop on third-party (3P). These keys address Auto mode and bypass permissions mode, the two modes in which Claude uses most sites without asking. There is a cost: with `autoModeEnabled` at `false`, the safety classifier no longer reviews Claude's actions on a site. An admin who only wants to limit the sites that Claude opens without a question restricts which sites Claude can open.